**I heard that you can pick where Claude's inference happens in Microsoft Foundry. Is that right?**

That is right for Claude in Microsoft Foundry hosted on Azure. Customers can choose where inference, the step in which the model processes a request and produces its response, is carried out. The choices include a US data zone, which Anthropic offers for teams with data residency requirements. Anthropic lists the US data zone as one reason to choose the "hosted on Azure" option, together with Azure authentication, billing and governance. Wherever the inference is processed, Anthropic operates it and is the data processor.